# Worked example: archiving an environment on Google Cloud (Anthropic managed)

A data team reaches Claude through Google Cloud (Anthropic managed) and wants to archive an environment named `python-data-analysis` using the Claude API's beta Archive Environment endpoint. An engineer sets the project, workspace and environment variables, then runs:

```bash
curl https://claude.googleapis.com/v1/projects/$ANTHROPIC_GOOGLE_CLOUD_PROJECT/locations/global/workspaces/$ANTHROPIC_GOOGLE_CLOUD_WORKSPACE_ID/invoke/v1/environments/$ENVIRONMENT_ID/archive \
    -X POST \
    -H 'Content-Length: 0' \
    -H 'anthropic-version: 2026-10-21' \
    -H 'anthropic-beta: managed-agents-2026-04-01' \
    -H "Authorization: Bearer $(gcloud auth application-default print-access-token)"
```

The `gcloud` subcommand supplies the Bearer token, and the environment route follows the `/invoke` segment of the URL.

The endpoint answers with a `BetaEnvironment`, the single Environment resource shared by cloud and self-hosted environments. Anthropic's sample 200 body is:

```json
{
  "id": "env_011CZkZ9X2dpNyB7HsEFoRfW",
  "archived_at": null,
  "config": {
    "networking": {
      "allow_mcp_servers": false,
      "allow_package_managers": true,
      "allowed_hosts": ["api.example.com"],
      "type": "limited"
    },
    "packages": {
      "apt": [],
      "cargo": [],
      "gem": [],
      "go": [],
      "npm": [],
      "pip": ["pandas", "numpy"],
      "type": "packages"
    },
    "type": "cloud"
  },
  "created_at": "2026-03-15T10:00:00Z",
  "description": "Python environment with data-analysis packages.",
  "metadata": {},
  "name": "python-data-analysis",
  "type": "environment",
  "updated_at": "2026-03-15T10:00:00Z",
  "scope": "organization"
}
```

Reading from the outside in, `id`, `name`, `description` and `metadata` describe the environment. The fields `created_at` and `updated_at` hold timestamps, and `archived_at` is shown as `null` in this sample. The object's `type` is `"environment"` and its `scope` is `"organization"`.

Inside `config`, the value `"cloud"` marks a cloud environment. Its `networking` object is of type `"limited"`, sets `allow_mcp_servers` to `false` and `allow_package_managers` to `true`, and lists one entry in `allowed_hosts`. Its `packages` object has six lists, for `apt`, `cargo`, `gem`, `go`, `npm` and `pip`, and only `pip` is populated.